Approval gates, the steps at which Claude stops and waits for the owner's decision, stay the same when a new tool enters the month-end flow. A tool added through `build-connector` is treated like any other optional connector as soon as its connection exists, and it operates under those gates too. The rule is stated in close-month, the skill in Anthropic's Small Business plugin that closes the books, forecasts cash and publishes the packet.